An on-call engineer for a travel booking assistant sees background agent work on the company's Kubernetes cluster. He needs to know which sessions it belongs to before stopping anything.

The cluster hosts self-hosted Claude Managed Agents, where dynamic workflows (beta) let an agent write a script that starts many agents. The server executes each script as a workflow run. This command lists the open runs, giving him session IDs and run IDs:

```bash
kubectl -n cma-server exec deployment/cma-server -- /usr/local/bin/cma-server sched -config /etc/cma-server/config.yaml runs
```

One condition changes the command. If the server values file sets `earlierNames: true`, he has to use the earlier object names in it. With the IDs in hand, he can run the same command with `end-run <session-id> <run-id>` in place of `runs` to end one run, which can't be resumed afterward.